Quarterly cleanup has come round at a media streaming startup, and Dario is deleting unused cloud resources. On his list is a Cloud Storage bucket that one region has retired from its settings for Claude on Google Cloud's Agent Platform. He would like to delete it, or at least remove Anthropic's access.

He should check a date first. In the Claude API's beta Google-managed project Data Controls API, a bucket that a region has retired is described by a `BetaGoogleManagedProjectRetiredBucket` object, which has an `expires_at`. Until `expires_at`, the customer is to keep the bucket, and Anthropic's access to it, as they were when the bucket passed verification.

That instruction covers both of Dario's ideas, since one removes the bucket and the other alters the access. He takes the bucket off this quarter's list and notes its `expires_at`.